A 30-day data retention requirement can still apply to certain models on Claude Platform on AWS even when an organization has Zero Data Retention (ZDR). The models concerned are called Covered Models, and Claude Opus 5.6 is one of them. Qualifying to use them under ZDR lifts the requirement, and the account representative is the person to ask about that. Without qualification, ZDR-dependent work can stay on a model that carries no such requirement.